The error handler in a veterinary clinic's appointment assistant switches on HTTP status alone, and anything it doesn't recognize lands in a bucket called "unknown." Its developer wants a better way to tell when the request itself is at fault.

The Claude API names the kind of failure in the `type` field of the JSON `error` object. When the format or content of a request has an issue, the response is HTTP 400 with the type `invalid_request_error`. That type isn't tied to 400 alone: the API might also use it for other 4XX status codes that have no error type of their own.

The handler should therefore read `error.type` and `error.message` alongside the status. The message matters because a 400 is also returned when usage reaches an organization or workspace spend limit that the customer set, which is a different problem from a badly built request.